"Default aggregation hiding per-shard" is a checklist item for the `incident-investigate` skill in Anthropic's claude-tag-oncall plugin. It points out that dashboards default to avg or sum across hosts or pods, so before declaring "the service" fine or broken one should switch to max or group by host, pod or shard. It also names the reverse trap: a consumer pinned to a single series of a per-instance metric may be reading a dead instance's last minutes. The fix there is to aggregate across series in the query and never index into the list.